Climbing-gym members constantly ask the front-desk bot to find a particular class, and now and then they want the full timetable. The developer needs three tiers from one calendar service: an action Claude sees from the start, an action that is available but held back, and everything else off.

One `mcp_toolset` in the MCP connector (a beta Messages API feature for remote Model Context Protocol servers) expresses all three by combining an allowlist with deferred loading:

```json
{
  "type": "mcp_toolset",
  "mcp_server_name": "google-calendar-mcp",
  "default_config": {"enabled": false, "defer_loading": true},
  "configs": {
    "search_events": {"enabled": true, "defer_loading": false},
    "list_events": {"enabled": true}
  }
}
```

`search_events` overrides both defaults, so it is on and not deferred. `list_events` overrides only `enabled` and inherits `defer_loading: true`, meaning its description is not sent to the model initially. Deferred loading is used with the tool search tool. All remaining tools are disabled.